`always_ask` and `auto` are the two policies under which a Claude Managed Agents tool call can end up waiting for your approval. With `always_ask`, the call waits. With `auto`, it waits when the server reaches no determination. In either case, the terminal view of `ant beta:sessions connect` (`ant` CLI 1.32.0 or later) changes its input line to the prompt **Allow tool call?** so that you can answer.